**Q: I lost the terminal output from my tau2-bench test run. Can I still see cost and tokens for the check that my thinking and effort settings took hold?**

You can read them from the results file instead of the `Agent Performance Metrics` panel. The eval-audit-and-sweep skill in Anthropic's "Picking the Right Model" workshop supplies this one-liner:

```bash
python3 -c "import json,glob; p=sorted(glob.glob('data/simulations/*/results.json'))[-1]; d=json.load(open(p)); s=d['simulations'][0]; out=sum((m.get('usage') or {}).get('completion_tokens',0) for m in s['messages'] if m.get('role')=='assistant'); print('file:',p); print('output_tokens:',out); print('cost:',s['agent_cost'])"
```

It takes the last entry of the sorted `data/simulations/*/results.json` glob and sums `completion_tokens` over the first simulation's assistant messages, with `(m.get('usage') or {})` covering messages without usage. It then prints the file, the output tokens and `agent_cost`.